# Hypothesis Testing as Taught in Anthropic's statistical-analysis Skill

Two numbers in a report will often differ, and the analyst must judge whether the gap means anything. The `statistical-analysis` skill in Anthropic's Data Analyst plugin (anthropics/knowledge-work-plugins) assigns this job to hypothesis testing, which it says is used to determine whether an observed difference is likely real or could be due to random chance. Three common settings are named: reading A/B test results, comparing a metric before and after a product change, and comparing segments, for instance to learn whether enterprise customers really have higher retention.

The framework begins with two statements. The null hypothesis, H0, holds that there is no difference, and it is the default assumption. The alternative hypothesis, H1, holds that a difference exists. The analyst next chooses a significance level, called alpha, which is typically 0.05 and corresponds to a 5% chance of a false positive. A test statistic and a p-value are then computed. When p is below alpha, H0 is rejected, and the result counts as evidence of a real difference.

Rejecting H0 establishes statistical significance, meaning the difference is unlikely to be due to chance. Practical significance is a separate property: the difference is large enough to matter for business decisions. A result can have the first without the second, and the skill notes that this is common with large samples.

Running many tests brings a further hazard, known as the multiple comparisons problem. Testing 20 metrics at p=0.05 means that about one will look significant by chance alone. The skill offers two responses: apply the Bonferroni correction, which divides alpha by the number of tests, or report how many tests were run. An analyst who examined many segments before finding one that differed should also say so.